**Questions and answers: the `incident-triage-runbook` skill**

*What is it?*
It is a skill in the "Ship Your First Managed Agent" workshop, a sample in Anthropic's anthropics/cwc-workshops repository on GitHub. It holds an SRE team's runbook for triaging latency and error-rate incidents in production on the workshop's fictional e-commerce stack.

*When does the agent use it?*
The skill's description names the triggers: investigating an incident, a latency spike or elevated error rates, or being asked "what caused X" about a production service.

*Should the agent begin with the logs?*
No. Triage opens with the deploy history for the previous 6 hours, and the runbook explicitly says not to open the log first.

*What if the agent doesn't know a metric's name?*
The runbook points out a property of the workshop's `get_metrics` tool: given a name that doesn't exist, it lists the metric names that do.

*Which code changes does the team watch for?*
Under the heading "Things that have burned us", the runbook gives five, roughly from most to least frequent. First is a batch replaced by a per-row query, and second is a cache decorator removed "temporarily". After those come a new query lacking an index, a blocking call inside an async handler, and finally a retry loop without backoff.

*How long should the agent's answer be?*
Short. The reply ends in a single root-cause line, and whatever precedes that line counts as evidence and is kept brief. The full account is reserved for the postmortem document.